**`RBACRoleSource` in the Claude API is a single type that only covers custom roles, correct?**

No. In the Claude API's RBAC Roles reference, part of the organization endpoints, `RBACRoleSource` (the RBAC Role Source type) is defined as one of two variants:

```
RBACRoleSource = RBACRoleSourceBuiltIn or RBACRoleSourceCustom
```

`RBACRoleSourceCustom` is only one of the two possibilities, and `RBACRoleSourceBuiltIn` is the other. Code that handles an `RBACRoleSource` value should therefore account for both the built-in variant and the custom variant, since handling the custom one alone leaves out half of the definition.